**Back from a long break: will the CLI hand me a stale token?**

*So I signed in with `ant auth login` this morning, got pulled into meetings all afternoon, and now I want to pick up my Claude API experiments in curl again. I assumed the print command just dumps whatever was saved earlier, even if it's gone bad. Is that right?*

The command does more than dump a saved value. When the active profile's access token has expired, or is close to expiring, `ant auth print-credentials --access-token` refreshes it first and then prints it. To benefit from this on each request, run the command inside your `curl` call instead of reusing a token you copied hours ago:

```bash
-H "Authorization: Bearer $(ant auth print-credentials --access-token)"
```